**Q: I pulled two versions of the same Bedrock agent through the Anthropic Terraform provider, and `created_at` is identical on both. Is something broken? I expected it to tell me when each version was made.**

Nothing is broken. In the `anthropic_beta_bedrock_agent` data source, `created_at` records when version 1 of the Managed Agents agent was created, so every version shows the same value. The timestamp you want is `updated_at`, which tells you when the version you retrieved was written. A third timestamp, `archived_at`, gives the moment the agent was archived and is null if it has not been archived. All three are read-only Strings.